A data engineer is writing an import check for a test load of health records and needs to know which fields each kind of record cannot do without. The fhir-developer-skill, in Anthropic's anthropics/healthcare repository, lists the required fields for FHIR R4 resources:

| Resource | Required fields |
|---|---|
| Patient | none |
| Observation | `status`, `code` |
| Encounter | `status`, `class` |
| Condition | `subject` |
| MedicationRequest | `status`, `intent`, `medication[x]`, `subject` |
| Medication | none |
| Bundle | `type` |

Everything else is optional. On Condition, that includes `code` and `clinicalStatus`, so a Condition with only a `subject` passes. On Encounter, it includes `subject` and `period`. Patient and Medication have no required fields at all, so her check should not reject them for a missing field. MedicationRequest is the strictest of the seven, with four fields. The skill has a FHIR API answer a missing required field with `422 Unprocessable Entity`.